The CONNECTORS.md file of the Operations plugin, in Anthropic's knowledge-work-plugins repository, describes plugins as "tool-agnostic". By this it means that workflows are described in terms of categories, such as ITSM, project tracker and knowledge base, rather than specific products. A configuration file named `.mcp.json` pre-configures specific MCP servers, but the document states that any MCP server in the relevant category works.